**I ran `prompt-audit`. Doesn't that mean my Claude costs have been reviewed?**

*It went through our prompts, so I ticked "cost review" off the sprint board.*

Untick it, because only part of the ground was covered. The claude-api skill's `prompt-audit` subcommand examines the prompt surface alone: prompts, skills and tool descriptions. The holistic cost pass is a different subcommand, `cost-optimize`, which covers request shape, caching, loop structure, output, batching, effort and model. The two are nested. `cost-optimize` runs the prompt audit as one sub-lever of input-token hygiene, which is itself one of several levers that lower spend without lowering quality. For a review of Claude API spend as a whole, run `/claude-api cost-optimize`.